A developer is moving to another team, and her manager wants two lists before the handover: the Claude keys she set up, and the Claude keys that act as her. He assumed one filter would cover both.

The Claude API's List API Keys endpoint (`GET /v1/organizations/api_keys`, a beta organization endpoint) treats these as separate questions. The `created_by_user_id` parameter matches on the ID of the User who created the key. The `principal_ids[]` parameter matches on the user or service account that the key acts as.

```bash
curl -G https://api.anthropic.com/v1/organizations/api_keys \
    -d 'created_by_user_id=user_01WxYzAbCdEfGhJkMnPqRsTu' \
    -H 'anthropic-version: 2026-10-21' \
    -H "Authorization: Bearer $ANTHROPIC_API_KEY"
```

That request produces the first list. For the second, he sends her user ID as `principal_ids[]=user_01WxYzAbCdEfGhJkMnPqRsTu` instead.